# Worked Example: Checking a Baltimore Parcel with Maryland Community Compass

Suppose a developer is considering a property in Baltimore City and wants to learn what affects it. The developer has added Maryland Community Compass to Claude and is working from a US-based network, which the platform's MCP server (the service that exposes its tools to Claude) requires. There are no credentials to enter, since the server needs no authentication. Its more than 20 tools are read-only and cover any Maryland address, parcel, or geography.

**Locating the site.** The tools `geocode_address` and `lookup_parcel` are named for addresses and parcels. The Site Feasibility feature evaluates a parcel across hundreds of federal, state, and local datasets, property records among them.

**Looking for overlays and constraints.** Site Feasibility includes Maryland place-based program overlays such as Opportunity Zone, Enterprise Zone, and Sustainable Community. It also covers environmental cleanup sites, historic register listings, conservation easements, green infrastructure, and Baltimore City Vacant Building Notices. Lookup tools on these subjects are `lookup_environmental`, `lookup_historic`, `lookup_natural_resources`, and `lookup_vacancy_notices`.

**Reading the zoning.** Full zoning ordinance text is included for all 24 of Maryland's county-level jurisdictions, plus more than 100 municipalities that have independent planning authority. The zoning tools are `lookup_zoning_and_context`, `list_zoning_jurisdictions`, `list_zoning_sections`, `read_zoning_section`, and `search_zoning_text`.

**Widening the view.** For context beyond the property line, the server offers `lookup_neighborhood_indicators`. Its other utility tools are `get_statistics`, `list_filter_options`, and `get_data_sources`.